**What overrides `defaultModelEffort` in Code**

`defaultModelEffort` is the key in Claude Desktop on third-party (3P) that sets the default model's starting effort level, meaning how much thinking Claude puts into each response. In Code, it yields to two settings that belong to Claude Code: the `CLAUDE_CODE_EFFORT_LEVEL` environment variable and `effortLevel` in Claude Code's settings. When either one is present, it takes priority over `defaultModelEffort`.